A board member opens a quarterly security report and sees that flagged issues have multiplied since the company began using AI tools. She asks whether the company has suddenly become far less safe.

Noopur Davis, EVP, Chief Information Security and Product Privacy Officer at Comcast, offered a way to read such numbers in Anthropic's article of October 6, 2026. Comcast had used Claude Mythos Preview through Project Glasswing, Anthropic's limited access program for critical infrastructure defenders. Davis said discovery is becoming faster and easier and the volume of findings is enormous. Validating that volume, Davis said, "is the new bottleneck."

Davis drew two lines. A finding becomes a vulnerability only after validation confirms the underlying issue. A vulnerability becomes exploitable only when it can actually be exploited in the target environment. By that reasoning, the board member's useful question is how many of the flagged issues have passed each test.